**Reusing a Messages request body in a batch or on another cloud**

Copying a working `claude-fable-5-2` request body into a Batches API job needs one removal first, because batches reject the field that enables server-side rescue of refusals. That rescue is also absent on Vertex AI, Amazon Bedrock and Microsoft Foundry. For Claude Platform on AWS the position is less definite: Anthropic simply does not list the feature for it. The field to strip is the beta `fallbacks` parameter, which looks like this:

```json
"fallbacks": [{"model": "claude-opus-4-8"}]
```